When a hook input in the TypeScript Agent SDK has `hook_event_name` equal to `"Notification"`, the callback can count on two strings: the text in `message` and the kind in `notification_type`. A `title` might accompany them, but code has to cope with its absence. The type describing this input is `NotificationHookInput`, one member of the `HookInput` union passed to every hook callback.

```typescript
function formatNotification(input: HookInput) {
  if (input.hook_event_name !== "Notification") return;
  const heading = input.title ?? input.notification_type;
  console.log(`${heading}: ${input.message}`);
}
```